A financial advisor who wants prepared workflows in Claude Cowork, fed with live data from the firm's existing tools, can get the skills and the third-party connectors in a single install. Anthropic packages them as a plugin named Claude for Financial Advisors. Its files are kept on GitHub under `anthropics/claude-for-financial-advisors`, and the connectors are how the workflows reach each firm's systems.